# Subagent threads compared with workflow run threads

Session threads in Claude Managed Agents (beta, header `managed-agents-2026-04-01`) come from more than one origin. Each agent in a multiagent session works in a thread of its own, where you can examine its activity, and a workflow run creates threads too. Client code that handles both kinds the same way will meet three differences.

| Question | Subagent thread | Workflow run thread |
| --- | --- | --- |
| Does it count toward the limit of 25 child threads at a time? | Yes, and it still counts while idle until you archive it | No, it is exempt |
| Does a `user.interrupt` that names it stop it? | Naming it in `session_thread_id` is how you stop it | No, the interrupt stops nothing |
| Does an interrupt close its pending tool calls? | Yes | Do not rely on it |

**The limit.** Run threads share their exemption with advisor consultation threads. The primary thread, which is the session-level event stream, is not counted either.

**Interrupts.** In a session with dynamic workflows, no interrupt ends a workflow run. A stop button built only on `user.interrupt` therefore leaves runs open.

**Session status.** The session's `status` is an aggregate, and any `running` thread makes the whole session `running`. Workflow runs add a second cause: a run that is running can keep the session `running` while all of its threads are out of work. A `running` session does not prove that some thread is active. The session reports `idle` when no thread is working and a thread is waiting on your client.